**How to scope Claude Code inside a monorepo**

These steps follow Anthropic's May 2026 guidance for running Claude Code in large codebases. They rest on one constraint that Anthropic identifies: too much context in every session degrades performance, while too little leaves Claude without a sense of where to look.

1. **Layer the CLAUDE.md files.** CLAUDE.md is a context file that Claude Code reads automatically. Restrict the root file to pointers and critical gotchas, since anything more drifts into noise, and put local conventions in subdirectory files. Claude adds these files together as it moves through the codebase.

2. **Start the session in the subdirectory that the task concerns.** Anthropic recommends this over the repo root because Claude works best when scoped to the relevant code. Starting lower can feel counterintuitive where tooling assumes root access, but Claude Code walks up the directory tree automatically and loads each CLAUDE.md file on the way, so the root context still arrives.

3. **Write test and lint commands into each subdirectory's CLAUDE.md.** Running the full suite after changing one service causes timeouts and fills context with irrelevant output. Service-oriented codebases, where each directory has its own test and build commands, suit this step well. Compiled-language monorepos with deep cross-directory dependencies make it harder and may need project-specific build configurations.

4. **Exclude the noise.** Use `.ignore` files to keep generated files, build artifacts and third-party code out of view, and commit `permissions.deny` rules in `.claude/settings.json`. Committed rules are version-controlled, so every developer gets the same exclusions without configuring them.

5. **Allow local overrides where generated files are the work.** Developers who maintain code generators can override the project-level exclusions in their local settings, and the rest of the team is unaffected.